**Q: A nightly job asks Claude to classify support tickets, draft replies and write a weekly digest, all in one request. The results wander from run to run. What should I change first?**

Split the job into several prompts. This technique is called prompt chaining: you break a complex task down into smaller, consistent subtasks, and each prompt you send to Claude covers a single one of them. For your job that means three prompts: one to classify the tickets, one to draft replies and one to write the digest. Chaining is one of the prompting techniques for making Claude's output more consistent, and it is aimed at complex tasks like yours, where several different kinds of work are bundled together.